`agent_toolset_20260401` is the tool type that gives a Claude Managed Agents (beta) agent its built-in tools. Those are the same tools that the Claude Agent SDK runs in your process against your filesystem, but here they execute inside the session sandbox and work against `/workspace`. Add the entry to the agent's `tools` list, as in this Python call:

```python
agent = client.beta.agents.create(
    name="Task Runner",
    model="claude-opus-5-6",
    tools=[{"type": "agent_toolset_20260401"}],
)
```